A weather-data startup schedules an agent to tidy its scripts at 3 a.m. The first run stalled waiting for permission to use a tool, so a developer changed the Rust approval function to return `true` for everything.

That shortcut is the wrong fix on Claude Managed Agents (beta). Under the `auto` permission policy, a tool call can pause until the application confirms it. An application should never allow every paused call, and when nobody is watching the run, it should deny them. For the overnight job, the developer-written function becomes:

```rust
fn approve(_name: &str, _input: &serde_json::Value) -> bool {
    false // unattended run: deny
}
```

In the Rust SDK's event loop, `false` maps to `BetaManagedAgentsUserToolConfirmationResult::Deny`, which is sent with `BetaManagedAgentsEventParams::user_tool_confirmation` along with the call's ID. For daytime runs that an engineer is watching, the function can ask that engineer to decide.